A tool call that keeps failing with the same bad argument until the user steps in manually can trace back to how the Model Context Protocol (MCP) server reports validation failures. If the model is never told why its input was refused, it repeats the error and the task collapses, even though feedback would have let it recover. MCP proposal SEP-1303 (2025-08-05) attributes this chain of events to validation errors returned as Protocol Errors, which stop at the client.